**Q: Our agent changes its tools during a conversation and pulls in MCP servers. Which Claude Messages API errors should I expect from that?**

Plan for three HTTP 400 codes from `POST /v1/messages`, read from `error.details.error_code`:

- `tool_name_conflict`: a tool made available in `messages` takes a name already held by an available tool of another kind, or by a tool of another MCP server.
- `tool_reference_unresolved`: a tool change or MCP tool listing references a tool or MCP server that is not defined at that position in the conversation.
- `available_tools_limit_exceeded`: the tools available after a message exceed a limit on their number or their size.

Position matters for the second code, and the third can be triggered by size as well as by count.